Pending `tool_use` blocks in the last response stored in `messages` get their answers in the same message that ends an async tool call early on the Claude Messages API. The typical one is a held wait call: Claude called the `wait` tool because it had nothing to do until a slow result arrived, and the application left that call unanswered. The recommended reply to it sits beside the `failed` result:

```json
{
  "type": "tool_result",
  "tool_use_id": "toolu_02",
  "content": "A result arrived."
}
```